Near the start of a very long Claude Code session, a research software engineer complained about a shell command. Hours later she wants to know whether an analysis of the conversation will reach that far back, and what it will report. In the hookify plugin from anthropics/claude-plugins-official, the `/hookify` command's conversation-analysis prompt answers both points.

The prompt focuses the agent on the most recent issues, the last 20-30 messages, and says not to go back further unless explicitly asked. An older complaint like hers falls outside that window unless a longer look is requested.

Each finding comes back as a structured item with five parts: category (type of issue), tool (which tool was involved), pattern (a regex or literal pattern to match), context (what happened) and severity (high/medium/low).